A developer at a bike-share company wants Claude to check dock availability from Slack. The fleet service's host also serves administrative endpoints, and he wants to know how far a stored key would reach.

He adds the key as a Claude Tag Bundle credential through the Claude Tag API (beta, Claude Enterprise organizations only). A Bundle holds credentials that Claude uses to call outside services. The request sends a name, the service's hosts, and an `auth` object with the secret. In C# and Go that object is called `Auth`. In Python, the name and hosts are `display_name` and `allowed_hosts`.

The default reach is wide. Claude can use the credential with every HTTP method, and the credential covers every path unless the request sends path prefixes. To keep it to the availability endpoints, he sends path prefixes, which the returned credential shows in `path_prefixes`.